Consider `2027-02-09T09:00:02Z` and `2027-02-09T09:00:02.417305Z`. The first is the earlier moment, yet a character-by-character comparison sorts it second, because `Z` comes after `.`. Both shapes can occur in Security posture results from the Compliance API on Claude Platform, where a time carries either no fractional digits or exactly six. Parsing each value into a time before comparing avoids the error, and this applies to fields such as `evaluated_at`.